The C2PA manifest is the signed Content Credential that the Claude API embeds in supported image, video, and audio files produced in the code execution sandbox. It does not alter the file's visible content. It does add a few kilobytes to the file. As a result, the copy that you download through the Files API has a different size and a different checksum from the file as it exists inside the sandbox container.